A developer behind a theater's ticketing assistant learns about Claude model shutdowns from forum chatter and worries that one could land in the middle of a holiday run without warning.

There is an official place to look and a minimum lead time. Before a model retires, Anthropic announces the retirement on the model deprecations page at platform.claude.com/docs/en/about-claude/model-deprecations. That page lists all API deprecations along with their recommended replacements. For publicly released models, Anthropic gives at least 60 days' notice before retirement; the guarantee is stated for publicly released models only.

The developer bookmarks that page and checks it regularly for the assistant's model ID. The partner-operated platforms, Amazon Bedrock and Claude Models on Google Cloud (Google managed), set their own retirement schedules, so a deployment there follows the dates in that platform's model tables.